Kwame administers Claude for a university department and automates his routine work with a small Go program. Two chores are still manual: keeping up with staff requests for connectors, and changing the list of permitted network addresses whenever an office moves.

Both chores came within reach of the Anthropic Go SDK (anthropic-sdk-go) in version 2.20.0, released on 2026-12-09. That release added Connectors, Connector Requests and Connector Request Blocks to the Admin API. It also added support for reading and replacing the IP allowlist. Since those are the two operations it named, Kwame's program can read the current allowlist first and then replace it with the revised one. The release added endpoints for Claude Tag Bundle repositories and plugins as well. His program needs 2.20.0 or later for any of these.